**Uploading when the browser executor cannot read the caller's files**

Some deployments of the browser toolset in the Claude platform's beta Messages API have a browser executor that cannot read the caller's filesystem. For that case, a file upload refers to files the harness has staged, listed in `document_ids`. Files located on the browser executor's own filesystem are listed by path in `paths`. Each field is an optional array of strings needing at least 1 item:

```
minItems: 1
```

Both fields belong to `BetaBrowserFileUploadInput`.